**Q: Once an analytics agent is accurate, rolling it out to non-analysts is basically the same job, right?**

Anthropic's data team found otherwise. In its August 2026 article on Claude Tag, the team wrote that getting an agent to be accurate and getting it deployed where non-analysts can use it "turned out to be quite different motions." Its accuracy work had centered on Claude Code, where data scientists and data engineers develop. Reaching the rest of the company meant Slack, where Anthropic's internal data analytics agent is built on Claude Tag (public beta as of August 2026). Anyone at the company can ask that agent data-related questions and receive answers backed by the same governed definitions that analysts use.